**What clearing a label costs in reports**

Clearing a Claude Enterprise project tag leaves a lasting gap: whatever usage the claude.ai project has while the tag key is without a value shows as untagged, and restoring the tag doesn't fill it in. Restoring isn't possible at all if the tag key or the value is archived. With that settled, remove the tag by updating its tag key to `null` in the beta Admin API, written `None` in the Python SDK's `projects.tags.update`, which responds with the tags still on the project:

```python
import anthropic

client = anthropic.Anthropic()

remaining = client.beta.organization.apps.projects.tags.update(
    "claude_proj_01KGp4eZNug9ri4kE35RSppq",
    tags={"cost_code": None},
)
print(remaining.tags)
```